**Our data skill keeps working out the same table layouts on every question. What should I add to it?**

Add a reference file that documents the schemas. The skill-creator skill in Anthropic's financial-services repository gives this as its example of when a reference is useful: a `big-query` skill built to handle queries like "How many users have logged in today?" Its analysis notes that querying BigQuery requires re-discovering the table schemas and relationships each time, so a `references/schema.md` file documenting the table schemas would be helpful to store in the skill. Files in a skill's `references/` folder are documentation intended to be loaded into context as needed.